To learn when an Anthropic employee actually viewed your content, do not rely on the moment the event appeared in the Compliance API Activity Feed, since the view might have happened up to 2 business days earlier. Access Transparency on Claude Platform stores the time of access in `accessed_at`. A separate question is when Anthropic recorded the event, a time that is usually, though not always, followed shortly by the event becoming visible. That recording time is held in `created_at`.